Tomás is building a connector for a catering company, and its booking tool goes back and forth with the customer: date first, then menu, then headcount. He wants to count these exchanges correctly so that he can budget them, but he isn't sure what counts as one.

The back-and-forth is MCP elicitation, which lets a remote MCP server ask the person using Claude for input during a tool call. On specification version 2026-07-28, the unit is the round. One `input_required` result from the server and the call that answers it make a round. If Tomás returns `input_required` three separate times and Claude calls back after each, he has used three rounds.

Rounds and requests are counted separately, since one result can carry several requests. In a Claude chat conversation, he should keep to nine rounds in one tool call and four requests in one result.